**Q: Which files does `/corporate-legal:customize` read first?**

Two of them. The customize skill in the corporate-legal plugin, part of Anthropic's anthropics/claude-for-legal repository, tells Claude to start by reading the plugin's own config and the shared company profile that sits one directory level up:

```
~/.claude/plugins/config/claude-for-legal/corporate-legal/CLAUDE.md
~/.claude/plugins/config/claude-for-legal/company-profile.md
```

The `CLAUDE.md` file is the config for the corporate-legal plugin itself. The `company-profile.md` file holds details shared across plugins, such as company name, industry and jurisdictions. Reading the config is the skill's first step, ahead of showing the user the current values or asking what should change.